**Stable extension (MCP)**

A Stable extension, as defined by SEP-3392 (Extension Lifecycle, a Final Process SEP for the Model Context Protocol, created 2026-09-25), is a released and maintained part of the MCP ecosystem that lives outside the core specification. Stable is one of the maturity stages in the lifecycle, alongside Experimental and Beta. An extension leaves the Stable stage in one of two ways: it is promoted to Core, becoming part of the core specification, or it is deprecated.